Members being blocked partway through their work is a sign that spend limits may not suit how a Claude Enterprise organization uses Claude. The measure that reveals it is time at limit, on the Usage page in Organization settings, and an upward trend there points to exactly this problem. The fix lives on that same page, where an admin can lift a default or give higher limits to the individual members who ran into their caps.